A logistics team's agent runs a script that calls the team's own shipment lookup, which returns a carrier's tracking link. The developer wonders when the agent can open that link.

This is a Claude Managed Agents (beta) session with async tools, in which Claude calls custom tools (tools the application runs) from scripts and not directly. The `web_fetch` tool opens only URLs that have appeared in the session through an accepted source, and here a URL in a custom tool's result can count only after two steps. Claude first reads that the script has ended, and then writes the whole URL in a message or a later script. At that point the tracking link can count, unless the result is marked `is_error: true`.

The same holds when the tool merely repeats input that a script built, so the team should keep `allowed_domains` set on `web_fetch` to the carrier sites it needs.